A crossword-clue generator gives different output each time, so its developer runs every test prompt several times per prompt version. Her script writes only the average, and the individual runs are lost.

For hillclimb eval reports, the hillclimb state schema (v2) keeps each run as a `RepResult`: one repetition of an example for a variant. It carries `scores`, shaped `{ [metric_id]: number }`, plus the optional fields `rep`, `status`, `explanation`, `model`, `perf`, `attachment` and `transcript` (a `Turn[]` list of conversation turns). `rep` is 0-based and defaults to the array index.

```json
"results": {
  "v1": [
    { "scores": { "solvable": 1 } },
    { "scores": { "solvable": 0 } },
    { "scores": { "solvable": 1 } }
  ]
}
```

These entries are reps 0, 1 and 2 without any `rep` field. If `solvable` is a binary metric, the report cell shows the rep-level pass rate, `67% (2/3)`.